`releaseChannel`, the managed-configuration key that picks Claude Desktop's update channel (since version 3.1623.0), needs its value written in lowercase: `stable` or `staggered`. The app does not fall back to the default when the value is malformed. A value that it cannot read is treated as `staggered`, and the capitalized `Stable` is such a value. A device configured that way typically ends up 7 to 14 days behind the `stable` channel, security fixes included.